Starting audio on a Sonos system from Claude is split across separate tools named for what is played. Albums, artists and tracks have `play_album`, `play_artist` and `play_track`. Playlists, radio and stations have `play_playlist`, `play_radio` and `play_station`. Sonos favorites and Sonos playlists have `play_sonos_favorite` and `play_sonos_playlist`, and line-in has `play_player_line_in`. Together with `pause`, these make up the playback tools listed for the Sonos plugin in the Claude marketplace.